**Q: "Bare metal" harness? What does the Claude Agent SDK cookbook README mean by calling Claude Code that?**

The phrase describes how little stands between the model and the task. The Claude Agent SDK cookbook README calls Claude Code the closest thing to a "bare metal" harness for Claude's raw agentic power, and explains this as "a minimal yet complete and sophisticated interface that lets the model's capabilities shine with the least possible overhead." The README says that certain capabilities earned Claude Code this description, among them breaking tasks into steps autonomously, choosing tools, maintaining context and memory across long-running tasks, and recovering gracefully from errors.